On a self-hosted Claude Managed Agents sandbox, an agent can use `bash` to modify the local copy of a memory store (public beta, text documents persisted across sessions) even when the store was attached without write access. The filesystem is not what guards it there; the restriction is applied by the upload path and by the worker's `write`/`edit` tools. Cloud sandboxes differ, because the mount itself is read-only at the filesystem level. Both behaviors come from the same setting, `"access": "read_only"`.